**Where custom tool block shapes are defined**

To find the complete definition of the blocks that a Claude Agent SDK custom tool handler puts in its `content` array, look in the MCP (Model Context Protocol) specification. Custom tools run on the SDK's in-process MCP server, and the shapes their handlers return, such as image blocks and resource blocks, are taken from the protocol. The type that defines them is `CallToolResult`, described in the tool result part of the specification's server tools page (version 2025-06-18).